Rafael uses Claude Code inside VS Code and likes to drop in extra screenshots while Claude is still busy with a task. In long conversations he keeps getting image errors, yet pictures he attaches while Claude is idle seem fine. He has started waiting for each reply to finish before attaching anything.

An update removes the need for that workaround. Claude Code normally resizes large images automatically. Before v2.1.299, in VS Code, the Desktop app, and the Agent SDK, images attached while Claude was working didn't get the resizing that other attached images get. They reached the API at their original size, which led to repeated image errors in long conversations. If Rafael's Claude Code is older than v2.1.299, he should update it.